Kenji is adapting his warehouse agent's loop so that a Claude-written script can page through stock records. His old loop rebuilt each request from the same fixed arguments plus the conversation history, and he wants to know whether anything else must carry over between requests.

One thing must: the container. In programmatic tool calling on the Claude API, the model's script runs in a code execution container and pauses while his code answers its tool calls. A paused script resumes only in its own container. Whenever a response has a `container`, its ID goes into the `container` parameter of the next request. With the Python `anthropic` SDK, where `m` is the response message and `extra` holds keyword arguments passed to every request:

```python
if m.container:
    extra["container"] = m.container.id
```

The check belongs inside the loop, after each response and before the tool results are sent.